An auction site written in Ruby has its own job system that reschedules failed work, so the developer wants Claude API calls to fail on the first error. The exception is the closing-summary request, which should keep trying harder than usual.

`max_retries` in the Anthropic Ruby SDK covers both needs. Its default is 2. Setting it on the client changes the default for all requests, and a value of 0 disables retries. Passing it inside `request_options` configures one request.

```ruby
anthropic = Anthropic::Client.new(
  max_retries: 0 # default is 2
)

anthropic.messages.create(
  max_tokens: 1024,
  messages: [{role: "user", content: "Summarize today's closed auctions"}],
  model: :"claude-opus-5-6",
  request_options: {max_retries: 5}
)
```

With this setup, ordinary calls through the client make a single attempt, while the summary call allows up to five retries.